PingOne's Email Address attribute is the target for both mappings when fixing a Claude SSO/SCIM email mismatch on an Enterprise plan or in a Console organization using SCIM. Open Connections → Applications → [Claude app] → Attribute Mappings. For SCIM provisioning, map `emails[primary].value` to Email Address. For SAML/OIDC sign-on, map the `email` attribute or claim to Email Address as well, then save. Existing records update only after a full provisioning re-sync, since an incremental sync leaves them unchanged.